A nonprofit director must justify to her board why staff should spend time writing workflow instructions for an AI that is already connected to their tools. She wants a short list of what improves.

Anthropic's December 2025 article on skills and MCP servers names three benefits of combining skills, which teach Claude a workflow, with MCP (Model Context Protocol) connections, which give Claude access to tools. The first is clear discovery: the skill encodes institutional knowledge about which sources matter for which tasks, so Claude stops guessing where to look. The second is reliable orchestration: the skill defines the sequence of a multi-step workflow explicitly, which makes it predictable. The third is consistent performance: the skill defines what "done" looks like for the team in structure, level of detail and tone. Anthropic notes that generic results, by contrast, need editing.